An application that needs fast, cheap Claude responses and may switch models later should use a setting that works on both kinds of model. Some models, including Claude Sonnet 5.5 and Claude Haiku 5.5, let the Messages API turn thinking off, while others, such as Claude Sonnet 5.6, always think. A request that turns thinking off through `thinking.type` breaks on the second group. The setting that works for both groups is `low` effort.